**Will Claude Tag warn us before we run out of monthly budget, and will it nag repeatedly?**

You get two warnings. Claude posts a heads-up in Slack when your organization's Claude Tag usage passes 75% of the monthly spend limit, the cap on how much of the usage balance it can use, and another at 90%. A channel with its own per-channel limit gets the same two heads-ups for that limit.

Repeats are restricted. Each threshold posts at most once per month for the organization's limit, and at most once per month for each channel's limit. The exception is a raised limit: afterward, the heads-ups can post again on the way to the new amount. Usage in a one-to-one DM with Claude doesn't post one.